**System design interview: a Claude API agent that can't finish its audits**

*Prompt for the candidate:* an agent audits software dependencies across many repositories. It has only five tools, yet long jobs end before the audit is done. What would you do?

**A strong opening** explains the failure. Tool definitions and accumulated `tool_result` blocks (tool outputs returned to Claude) both consume the context window, and either many tools or many turns can exhaust it mid-task. With five tools and long jobs, turns are the likely cause.

**The candidate then narrows the options.** On Claude Platform, tool search and prompt caching target tool definitions, by loading them on demand and by lowering the price of repeating them. This agent's tokens are going to results, so programmatic tool calling and context editing are the relevant pair.

**On programmatic tool calling,** listen for the mechanism. Claude writes one code block, Anthropic's code execution sandbox runs it, and the script calls the tool functions from inside the sandbox. Five `tool_use`/`tool_result` roundtrips become a single script, and the intermediate results never reach the conversation history.

**On context editing,** the candidate should say that it removes old `tool_result` blocks from a conversation in progress, with no restart, and suits long conversations whose early results are no longer relevant.

**Follow-up: which comes first?** In the suggested rollout for a high-volume agent, context editing is step three. Programmatic tool calling is the fourth and last step, considered once repetitive chains of small calls appear that could run as one batch. A careful candidate asks to read transcripts and check whether such chains exist.